**Which comes first: seeing Anthropic's eligibility list, or agreeing to the ZDR terms? I'd like to preview the list before we commit.**

The terms come first. Anthropic's eligibility list, which a platform uses to check which of its customers ("end customers") qualify for zero data retention (ZDR), is provided only after your company accepts the Platform Zero Data Retention terms. An admin of the organization that creates your user profiles accepts them in the Verification Portal, under **Programs**.

Don't hurry the acceptance just to get a look at the list. Accepting too early can give ZDR to end customers who aren't eligible. Read up on how to separate eligible traffic from other traffic before your admin accepts.